**Setup fails at the CA limit, but one of those CAs expired**

*Surely an expired certificate authority stops counting? Setup for our Claude Enterprise MCP tunnel is failing at the limit, and I want to know what my repair options are.*

Expiry doesn't free the slot. A tunnel holds at most 2 certificate authorities (CAs), which sign the proxy's server certificate, and every CA that isn't revoked counts, expired ones included.

There are two setup repairs for an MCP tunnel in Claude Enterprise: revoke a CA that is unused, or run setup again. Revoking the unused CA is the one that makes room. The setup component adds, views, and revokes CAs with a setup token, which an Owner or Primary Owner creates in claude.ai for 1 or 7 days and revokes after setup.